**Matching a Startup's Question to AWS Startup Advisor**

This guide pairs common situations with the capabilities claimed in the Claude marketplace listing for the AWS Startup Advisor plugin. Every entry in the right-hand column reflects what that listing says.

| Situation | What the listing says the plugin does |
|---|---|
| The team has not settled on an architecture | It recommends the smallest architecture that fits the startup's stage, credits and team. |
| The team has that recommendation and wants to begin building | It can scaffold the recommended architecture, meaning it sets up the starting structure. |
| The application runs on Heroku, Render, Azure or Google Cloud and the team wants to leave | It can migrate the user from any of those four platforms. |
| The application sends requests to an AI model (model calls) and the team wants them on Amazon Bedrock | It can move the model calls to Amazon Bedrock. |
| Something has gone wrong in the live system | It can investigate production incidents. |
| The founders are unsure whether they qualify for AWS Activate credits | It answers eligibility questions about those credits. |
| The founders want to know which startup offers are open to them | It finds startup offers the user can use. |

The listing presents these in a particular order. The architecture recommendation comes first, and the word "then" introduces scaffolding, migration, the move to Amazon Bedrock and incident investigation. Credit eligibility and startup offers follow as additional functions.

Consider a hypothetical startup that runs on Render and wonders about AWS Activate. Three rows apply to it: the recommendation sized to its stage, credits and team, the migration from Render, and the eligibility question about AWS Activate credits.